A watch started by `/ship` or `/steward` in Claude Code has Claude keep checking your pull request from your session and push fixes. It comes with a security warning: run one only where you trust everyone who can merge to the base branch or push to your branch. Any of those people can run programs on your computer with your credentials.